Months ago a web developer at an agency wrote a rule telling Claude Code to refactor one file at a time. His team has since moved to a newer model, and he is unsure whether the rule still earns its place.

Anthropic warns about exactly this in its May 14, 2026 article on large codebases. Instructions in CLAUDE.md, the context file Claude reads every session, are written for the model of the moment and can work against a future one. When the next model ships, they may turn out unnecessary or actively constraining. Anthropic's example is a rule to break every refactor into single-file changes: it may have kept an earlier model on track, yet it would stop a newer one from making coordinated cross-file edits that it handles well.

He should reexamine the rule and remove it if it now only gets in the way.